An agency director guards his schedule closely. He wants suggestions for when to call a prospect, but he does not want meetings appearing on his calendar that he never placed there.

The lead-triage skill in Anthropic's Small Business plugin handles this in its happy-path example with a calendar proposal, a list of open times that books nothing. For sample lead Sarah Chen it shows open 30-minute slots over the next 2 business days:

```
Open 30-min slots (next 2 business days):
  • Thu Apr 25 · 10:00–10:30 AM
  • Thu Apr 25 · 2:00–2:30 PM
  • Fri Apr 26 · 9:00–9:30 AM

No events created — pick one and book it directly.
```

As the last line states, no calendar events are created. Following this pattern, the director would look over the proposed times, pick one and book it himself.